**Q: To check whether my MCP servers connected, I've been reaching into private attributes of `ClaudeSDKClient` in the Python Agent SDK. It feels fragile. I assume there's no public way?**

There has been a public way since version 0.1.23. That release of the Python Claude Agent SDK added a `get_mcp_status()` method to `ClaudeSDKClient`, the SDK's client class. It queries the connection status of MCP (Model Context Protocol) servers, and it was added so that developers could get this information without accessing private internals.

If your installed SDK is 0.1.23 or newer, replace the private attribute access with a call to `get_mcp_status()` on your client instance. On an older version, upgrade the package first.